**What surrounds `<chunked_summaries>` in the combining prompt (Python)**

`<chunked_summaries>` is the XML tag pair that holds the per-chunk results in the merge step of Anthropic's Python meta-summarization example for the Claude API. Inside it goes `"".join(chunk_summaries)`. The text above the tags tells Claude what it is reading and what to do. The text below lists the details to extract, one per line. The opening part of the prompt is:

```python
details_to_extract_str = "\n".join(details_to_extract)

final_summary_prompt = f"""

You are looking at the chunked summaries of multiple documents that are all related.
Combine the following summaries of the document from different truthful sources into a coherent overall summary:

<chunked_summaries>
{"".join(chunk_summaries)}
</chunked_summaries>

Focus on these key aspects:
{details_to_extract_str}
"""
```